Trying a freshly started tunnel from Claude takes a new agent with a name, the prefilled model left unchanged, the tunnel added under **MCP servers**, and a selected environment. Watch for a warning that the environment blocks MCP servers, which can appear after that choice. For the MCP tunnels quickstart on Claude Platform, a research preview, all of this is set by clicking **Create session** and picking **Create new agent** from the **Agent** dropdown on the Claude Console Sessions page, `platform.claude.com/sessions`.